**Which GitHub token fields do people pin when federating Actions to Claude Platform?**

*I planned to copy the `sub` string from a token and match its beginning.*

Skip that plan. GitHub writes the subject (`sub`) in several formats, so the recommended Admin API federation rule matches individual claims rather than `subject_prefix`. Four claims are pinned: `repository_id`, `repository_owner_id`, `ref` and `event_name`. Alongside them sits an audience, which your workflow has to request when it obtains its token. In Python:

```python
match={
    "audience": "https://api.anthropic.com",
    "claims": {
        "repository_id": "<repo-id>",
        "repository_owner_id": "<owner-id>",
        "ref": "refs/heads/main",
        "event_name": "push",
    },
}
```

Hand this to `client.beta.organization.federation.rules.create`, authenticated with an `org:admin` OAuth token. Every job that a push to main starts will satisfy these claims, so main must be a protected branch.